A question such as "What did we decide about pricing last week?" can be answered by Claude from the record of the meeting itself. Claude locates the relevant meeting, reads its transcript and replies with the answer. This searching and recalling of past meetings is one of the capabilities described on the Claude marketplace listing for the Wispr Flow integration.